**Which IDs do I need to hand my workload so it can exchange tokens with Claude API Workload Identity Federation? Is the workspace always required?**

Three identifiers go in every token-exchange request: the federation rule ID (`fdrl_...`), the service account ID (`svac_...`) and your organization ID. The Claude Console's **Connect workload** wizard creates the rule and the service account, so write those two IDs down when it finishes.

The workspace ID depends on the rule. A federated token is scoped to exactly one workspace, so a rule covering more than one needs `workspace_id` in the request to say which; without it, the exchange fails. When a rule is enabled for a single workspace, the token is scoped to that workspace.